`CLAUDE_CODE_SUBAGENT_MODEL` is the Claude Code environment variable that names the default model for subagents, agent team teammates, and workflow agents. It applies to the ones that aren't assigned a model another way. The value can be an alias such as `haiku` or a full model name. Writing `inherit` has the same result as not setting the variable at all.

```bash
export CLAUDE_CODE_SUBAGENT_MODEL=haiku
claude
```